A data-cleaning service has a Stop button that shows "Stopping..." until the agent's feed echoes the request back. One day a user presses it while the run is paused at its spending budget, and the label never changes, although the request went through without complaint.

In Claude Managed Agents, the button sends a `user.interrupt` event, shown here with the TypeScript SDK:

```ts
await client.beta.sessions.events.send(session.id, {
  events: [{ type: 'user.interrupt' }],
})
```

Normally this event appears on the session stream twice: with `processed_at` as `null` while queued, then with a timestamp once processed. A session paused at its budget is the exception. The interrupt is accepted and ignored, and it never appears on the stream at all.

The button's logic shouldn't wait for an echo in that state, because neither the queued nor the processed sighting will arrive.